**Why Claude's requests reach your gateway without a token**

Your logs show requests from Claude carrying no token, or AWS or Google Cloud rejects them because they have no valid credentials. The failure can be partial: `GET` fails while `POST` to the same host succeeds. In Claude Tag, one cause is that Agent Proxy, the component that attaches a federated connection's credential, handled the request under a different entry that carries no credential and covers the same host, possibly by wildcard or `*`. That entry is an allowed domain.